The `agents` option of the Claude Agent SDK for Python defines subagents inline, directly in application code. It arrived in version 0.1.0 as a feature called programmatic subagents. Because the definitions are written in code, an application can create agents dynamically and has no dependency on the filesystem for them. The same release renamed the library from the Claude Code SDK to the Claude Agent SDK.